At its default of `4m`, `limits.mcp_call_timeout` lets one MCP tool call run for four minutes on a self-hosted Claude Managed Agents server. When a call is still running after that time, the server gives it up. The limit is measured for each call, and the setting's environment variable is `CMA_LIMITS__MCP_CALL_TIMEOUT`. After a change in the settings file, the servers need a restart.